**`state_changes` on a `browser_state` block (Claude Messages API)**

`state_changes` is an optional array on the `browser_state` block, which a caller places in `tool_result` content on `POST /v1/messages` to describe its browser after a browser toolset member call. The array reports two kinds of side effect from that call: tabs that were opened and changes in download state. It accepts at least 1 and at most 200 entries. When the call produced no such effects, leave the field out, because an empty list is never how "nothing to report" is expressed.

```json
{
  "type": "browser_state",
  "tabs": [{"tab_id": "t1", "title": "Docs", "url": "https://example.com", "active": true}],
  "state_changes": [{"type": "tab_opened", "tab_id": "t1"}]
}
```